Playwright, a browser automation library, is one way to write a custom driver for Anthropic's beta SDK toolsets in Python or TypeScript. A driver is the code that operates the browser or desktop for Claude. Writing one is an advanced case, reserved for when no provider's driver fits. The first thing to try, for either the browser toolset or the computer toolset, is a driver from a provider, which gets an agent going in a few lines of code.